Two different Google sign-ins are involved in getting access to Claude Models on Google Cloud (Anthropic managed), and they serve different tools. The SDK client relies on Application Default Credentials, set up with `gcloud auth application-default login`. Granting the `roles/claude.user` IAM role relies on the gcloud CLI's own login, which comes from `gcloud auth login` or `gcloud init`. On a freshly installed gcloud CLI, complete the CLI's login before you run the role grant.